**Q: When CAISey lists several households, how loosely does the Claude for Financial Advisors plugin match names? Client names are never typed the same way twice in my experience.**

The plugin's CAISey rules give a fixed list of differences to ignore. CAISey, CAIS's assistant, sometimes answers a household question by listing the households whose names match. Anthropic's Claude for Financial Advisors plugin tells Claude to look for the household it was handed among them, comparing names with these set aside: case, spacing, punctuation, a leading "the", the word "household" and a middle initial. The file `ask-caisey.md` gives two examples: "the Vasquez household" is "Vasquez Household", and "Isabel Vasquez" is "Isabel R. Vasquez".